Giving a Claude API agent generous output room brings a second decision with it: how the response is received. Consider a coding agent with `max_tokens` at 64,000, or one whose cap has been raised to the model's maximum output because losing even one attempt to truncation would be expensive. In both cases the client should not wait for the whole reply to arrive in one piece. Responses allowed to grow that large should be streamed.